Whether a different Claude model would serve an application better is settled by measurement on the application's real prompts and real data. Candidate models on Claude Platform are compared for how accurate their responses are, how good those responses are, and how they handle edge cases, and the results are then balanced against cost. All of this rests on a good evaluation set, made of use-case-specific benchmark tests, and having one is the step that matters most.